A commercial lawyer's team built its standard positions around one preferred governing law, but the subscription agreement on her desk chooses a different one. She is unsure whether the usual positions still hold.

The jurisdiction delta check in the saas-msa-review skill, part of the commercial-legal plugin in Anthropic's claude-for-legal repository, exists for this case. The skill explains that a playbook applies one governing-law preference globally while enforceability varies materially. It tells Claude to check the contract's actual governing law against the top divergences (non-solicits and non-competes, auto-renewal, liability exclusions, indemnification and confidentiality term) before accepting playbook positions at face value. Where a position conflicts with enforceability under that law, Claude flags it for the lawyer:

```
Your playbook prefers [X], but this contract is governed by [Y] law where [X] is [unenforceable / restricted / subject to statutory override]. `[jurisdiction — verify]`
```